The Harvest plugin for Claude supports several everyday actions. A user can start and stop a timer, and can log time or correct it. The same user can check a project budget or a time report, and can list invoices or draft them from tracked work. Each action is carried out as the signed-in person, within what that person's Harvest role and permissions allow.